# Subagents in a Claude API orchestration mode

An orchestration mode is a session-level switch, built by the application on the Claude API, under which the model splits substantive work into subtasks by calling a custom `Workflow` tool. In Anthropic's Python example, each of those subtasks becomes a subagent: a small nested agent loop, written as `run_subagent(model, prompt)`, with its own message list. A subagent has two tools. `bash` runs shell commands, and the custom `report_findings` tool delivers the final result.

The example sets `MODEL = "claude-opus-5-6"` and `EFFORT = "xhigh"`. Subagents work at the same effort level as the main loop because every request passes the shared constant in `output_config`. Setting effort at the top level of a request needs no beta header.

One turn consists of a streamed request followed by recording the reply. Here `client` is `anthropic.Anthropic()`, and `BASH_TOOL` and `REPORT_TOOL` are the two tool definitions:

```python
subagent_system = (
    "You are one agent in a larger parallel fan-out, assigned a single subtask. "
    "Investigate it directly, using bash to check facts rather than guessing, and finish "
    "by calling report_findings exactly once. Return findings, not narration."
)

with client.messages.stream(
    model=model,
    max_tokens=64000,
    system=subagent_system,
    output_config={"effort": EFFORT},
    tools=[BASH_TOOL, REPORT_TOOL],
    messages=messages,
    timeout=REQUEST_TIMEOUT_SECONDS,
) as stream:
    response = stream.get_final_message()
messages.append({"role": "assistant", "content": response.content})
```

The system prompt narrows the job in four ways. The agent is one member of a parallel group and owns one subtask, it confirms facts by running commands, it hands back findings instead of a story of its work, and it closes with a single report call.

`REQUEST_TIMEOUT_SECONDS` is 600. The limit applies to each API call, so a lost connection harms the one subagent that made the call and does not leave the entire run waiting.